A type mismatch stops Dinesh's build. He maintains an internal Rust tool for a logistics firm, and he wrote one helper to handle the result of every call that reads, changes or removes something attached to an agent's job, assuming all of them return the same struct.

They do not. In the Anthropic Rust SDK, the beta accessor `client.beta().sessions().resources()` manages the resources attached to a Managed Agents session, and its three single-resource methods share the path `/v1/sessions/{session_id}/resources/{resource_id}` but differ in return type:

- `retrieve(ResourceRetrieveParams)` sends GET and returns `BetaManagedAgentsGetSessionResource`.
- `update(ResourceUpdateParams)` sends POST and returns `BetaManagedAgentsUpdateSessionResource`.
- `delete(ResourceDeleteParams)` sends DELETE and returns `BetaManagedAgentsDeleteSessionResource`.

Listing uses a fourth type: `list(ResourceListParams)` calls `GET /v1/sessions/{session_id}/resources` and returns `Page<BetaManagedAgentsSessionResource>`. Dinesh needs separate handling for each of these awaited results.